Each morning, a language-practice app pastes a text file of learner preferences into its tutor agent's prompt. The agent's tools run on the team's own machines, and the developer wants a supported way to carry these notes between sessions.

Memory stores in self-hosted sandboxes fit this case. They are offered on the Claude API through Claude Managed Agents and are in beta on every model, including `claude-sonnet-5-5` and `claude-opus-5-5`. Requests need the beta header `managed-agents-2026-04-01`.

List the stores in `resources` when creating the session, up to 8 per session. Your worker then downloads each store under `/mnt/memory/` and syncs the agent's changes back. The worker must be `ant` CLI 1.33.0 or later, or `EnvironmentWorker` from the Python, TypeScript or Go SDK. The host needs a POSIX filesystem, so Windows is not supported, and `/mnt/memory` must be writable.